If each customer holds a veto over subprocessors, a processor cannot add infrastructure until customers approve it one by one. On-site audits on short notice pose a different problem, since they do not work at scale. Both risks appear in the defensive table that Claude uses when the user's company is the processor reviewing a customer's Data Processing Agreement, and both are answered with the team's playbook position (subprocessor changes and audit rights respectively). That table is part of `dpa-review`, a skill in the privacy-legal plugin of Anthropic's claude-for-legal repository.